Ngozi Pillai types `mcpdo tools/list` at her terminal and it works. She pastes the same line into a nightly script, and there it fails with an error.

This is deliberate in `mcpdo`, the experimental MCP client from `@modelcontextprotocol/inspector`. Leaving out the connection name falls back to the most recently used connection only on an interactive TTY. In a script or an agent, where stdin isn't a TTY, an unqualified command is an error. The rule keeps a background job from acting on whatever server she happened to touch last.

The direct fix is to name the connection:

```bash
mcpdo @my-server tools/list
```

If Ngozi does want the fallback in a non-interactive context, she can opt in:

```bash
MCP_ALLOW_DEFAULT_CONNECTION=1 mcpdo tools/list
```